# Design note: comparing stored agents with checked-in definitions

A team keeps its Claude Managed Agents definitions in version control and wants a script that reports drift between each file and the agent saved through `/v1/agents`. An agent is a persisted, versioned configuration, and its `model` field needs the most care in the comparison because what the team writes and what the API returns can differ in form.

**Two ways to write `model`.** A bare string names a Claude model and nothing else. Choosing an effort level requires the object form:

```json
{"id": "claude-opus-5-6", "effort": "high"}
```

Fast mode also requires the object form, through `speed`, and applies only to a model that has fast mode:

```json
{"id": "claude-opus-5-5", "speed": "fast"}
```

**Two ways to write `effort`.** The field takes one of the level strings `low`, `medium`, `high`, `xhigh` or `max`, or an object such as `{"type": "high"}`. Authors on the team use both styles.

**What comes back.** The response to a create or update call echoes `effort` as an object, whichever style was sent. It also fills in the `model` fields that the request left out, using their defaults. A file containing `"effort": "high"` therefore produces a response containing `"effort": {"type": "high"}`, possibly alongside fields the file never mentioned.

**Decisions for the script.**

1. Convert a bare-string `model` in a file to an object with an `id` before comparing.
2. Convert a string `effort` to object form, so that `"high"` and `{"type": "high"}` count as equal.
3. Allow for defaults, so that a `model` field present only in the response is not automatically reported as a manual edit.